A `tool_result` block on the Claude API should hold just the data that the tool produced. If Claude flags a tool result as prompt injection, take your own instructions out of the block and deliver them elsewhere. One valid place is a `user` turn that comes after the `tool_result` block. The move matters because Claude is trained to treat instructions inside tool results as potentially untrusted third-party content.